`heartbeat_precondition_failed` is an error code of the Claude API's beta Record Heartbeat endpoint, which maintains leases on work items in self-hosted sandbox environments. It arrives with HTTP status 412 and appears as the value of `error.details.error_code` in the response body. The code means that the request's `expected_last_heartbeat` query parameter does not match the stored heartbeat, so another worker may hold the lease. The general HTTP errors of the API can also be returned by this endpoint.